**Amazon Bedrock: profile organization and access type**

Amazon Bedrock uses user profiles, which attribute Claude requests to end customers, that are created in an Anthropic organization on another platform. The organization is on the Claude API, unless you create the profiles on Claude Platform on AWS instead. Bedrock works with a profile whose access type is `application` and with one whose access type is `passthrough`. The same two access types work on Claude Models on Google Cloud (Google managed).